# How many charts Task 4 produces, and where their data comes from

The initiating-coverage skill, part of the equity-research plugin in Anthropic's anthropics/financial-services repository, divides its work into numbered tasks. Task 4, Chart Generation, calls for between 25 and 35 charts. Twenty-five are required, and up to ten more are optional, added for greater visual density and storytelling.

Each required chart is tied to one of four origins. Task 1, the company research, supplies 9 charts. Task 2, the financial model, supplies 8. Task 3, the valuation, supplies 6. The remaining 2 come from outside the earlier tasks. Because the four groups together make up the full 25, the complete required set can be created only when Tasks 1, 2 and 3 are all finished and external data is accessible.

The two externally fed charts are chart_01, Stock Price Performance, which can use Yahoo Finance, Bloomberg or Alpha Vantage, and chart_34, Historical Valuation Multiples, which takes historical P/E and EV/EBITDA from Yahoo Finance or Bloomberg.

The optional charts fill the numbers 19 through 27, plus 35:

- chart_19: Customer Acquisition Trends
- chart_20: Unit Economics Evolution
- chart_21: Product Roadmap Timeline
- chart_22: Geographic Expansion Map
- chart_23: R&D Investment Trends
- chart_24: Sales & Marketing Efficiency
- chart_25: Working Capital Trends
- chart_26: Debt Maturity Schedule
- chart_27: Ownership Structure
- chart_35: Analyst Price Target Distribution

Adding any of these moves the total into the range of 26 to 35, and adding all ten brings it to 35.